**Which environment variables does an EKS pod set for Claude API federation?**

*And when is the workspace one mandatory?*

A pod that uses Workload Identity Federation with a Kubernetes-projected service-account token sets five variables on its container:

```yaml
env:
  - name: ANTHROPIC_IDENTITY_TOKEN_FILE
    value: /var/run/secrets/anthropic.com/token
  - name: ANTHROPIC_FEDERATION_RULE_ID
    value: fdrl_...
  - name: ANTHROPIC_ORGANIZATION_ID
    value: 00000000-0000-0000-0000-000000000000
  - name: ANTHROPIC_SERVICE_ACCOUNT_ID
    value: svac_...
  - name: ANTHROPIC_WORKSPACE_ID
    value: wrkspc_...
```

The first points to the file holding the projected token, which the Anthropic SDK exchanges for access. The others identify the federation rule, your Anthropic organization, the Anthropic service account and the workspace, so swap the placeholders for your own IDs. `ANTHROPIC_WORKSPACE_ID` becomes required when the federation rule covers multiple workspaces.